Each time the finance analyst at a retail chain wants a slightly different cut of Claude spending, she begins again and retypes the whole question. That habit is unnecessary in analytics chat, the Enterprise plan feature for asking Claude about organization usage, which requires analytics dashboard permissions. Claude keeps context within the conversation, so a short follow-up builds on the previous result. After "Show me daily spend for the last 30 days," she can refine with "what about just last week?", drill in with "break that down by product," or pivot to a related metric without starting over. Follow-ups such as "now compare that to last month" or "show me just Claude Code" refine the result in place.